The task prompt of Anthropic's Python support chatbot example for the Claude API has three layers. Layer one is static context, meaning fixed text about Acme Insurance and its products. Layer two is a set of sample conversations between a customer and the assistant. Layer three is the guardrails, a list of dos and don'ts. Each is drafted on its own, and a last step combines them into a single string:

```python
TASK_SPECIFIC_INSTRUCTIONS = " ".join(
    [
        STATIC_GREETINGS_AND_GENERAL,     # static context
        STATIC_CAR_INSURANCE,             # static context
        STATIC_ELECTRIC_CAR_INSURANCE,    # static context
        EXAMPLES,                         # sample conversations
        ADDITIONAL_GUARDRAILS,            # dos and don'ts
    ]
)
```